Suppose a user finds an MCP server and wants to connect their client to it, while the client's developer and the server's operator are unknown to each other. The two sides need trust with no earlier coordination. The Model Context Protocol (MCP) proposal SEP-991, created 2025-07-07, addressed this situation with Client ID Metadata Documents, where the client's identifier is an HTTPS URL pointing to its JSON metadata. Parties that already have a relationship are best served by pre-registration, according to the same proposal.